# Looking up claude.ai project names from a PHP service

A PHP service that pulls Claude Enterprise cost by project from the Usage and Cost Analytics API receives IDs such as `claude_proj_01KGp4eZNug9ri4kE35RSppq` and no names. Grouping by project is in beta and requires access to project tags. These steps add names to a November 2026 report.

1. **Fetch every report row.** The SDK requests all pages for you. Over raw HTTP, resend the request with `page` set to `next_page` until `has_more` is `false`.
2. **Call the name endpoint.** For IDs that begin with `claude_proj_`, use Get Chat Project Usage in the Claude Enterprise Analytics API, with the same Analytics API key. IDs that begin with `chan_` go to Get Project Usage.
3. **Send the month's dates.** Use `starting_date=2026-11-01` and `ending_date=2026-12-01`. The end date is exclusive, so December 1 is not included.
4. **Page the lookup.** These two endpoints stop on a different signal from the cost report: continue until `next_page` is `null`. The SDK and the `ant` CLI can handle this too.
5. **Join on the ID.** Find the response entry whose `projectID` equals the report row's `claudeProjectID`, then read `projectName`.
6. **Handle a missing name.** Either endpoint can leave a project without one.

The PHP SDK's spellings are easy to confuse with Java's. Both use `projectName` and `timeBucketWidth`, but Java writes `claudeProjectId` and `projectId` where PHP has a capital `ID`. The underlying API fields are `claude_project_id`, `project_id` and `project_name`. In C# and Go they become `ClaudeProjectID`, `ProjectID` and `ProjectName`.